One response from Get Skill Usage (`GET /v1/organizations/analytics/skills`), the Claude API endpoint that Claude Enterprise organizations call with a `read:analytics` key, may not hold every row. A string at the top level of the response is an opaque cursor pointing to the following page, whereas null signals that nothing remains. Grouped and ungrouped requests paginate the same way. The field to check is `next_page`.